**I'm building one provisioning script to reuse across several client companies that run Claude in Slack. Can I assume it'll work for all of them?**

No. Check two conditions for each client. First, the Claude Tag API, which configures and audits Claude Tag (Claude acting as a teammate in Slack), is a beta offered to Claude Enterprise organizations only. A client that isn't on Claude Enterprise can't use it at all.

Second, being on Enterprise doesn't guarantee every request method. If a client's organization has a restricted compliance configuration, zero data retention being one example, it may send `GET` and `DELETE` requests and nothing else. Any step in your script that relies on a different HTTP method won't be available to that client.